**How to fill in the one-page template of the executive-briefing skill**

The `executive-briefing` skill in Anthropic's claude-agent-sdk-demos repository gives Claude a one-page format for presenting research to executives. These steps follow the template from top to bottom.

1. **Complete the header.** It carries the topic, the date and the audience:

```
EXECUTIVE BRIEFING: [Topic]
Date: [Date] | Prepared for: [Audience]
```

2. **Write the Bottom Line.** Use two or three sentences that tell the audience what they need to know and what to do about it.

3. **List the Key Findings.** Each one is a bullet, and it includes a data point when one is available.

4. **State the Implications.** These bullets explain what the findings mean for the company or team the briefing concerns.

5. **Number the Recommended Actions.** Every item has three parts, in this order: the action, its owner and its timeline.

```
1. [Action] - [Owner] - [Timeline]
2. [Action] - [Owner] - [Timeline]
3. [Action] - [Owner] - [Timeline]
```

6. **Add Risks & Considerations.** This is the last of the five sections, again written as bullets.

7. **Close with the footer.** It holds a short citation list and names who to reach with questions:

```
Sources: [Brief citation list]
Contact: [Who to reach out to for questions]
```

8. **Indicate the confidence level.** The skill requires this every time and defines three labels. HIGH CONFIDENCE applies when there are multiple reliable sources and the data is verified. MEDIUM CONFIDENCE applies when the sources are good but some gaps remain. LOW CONFIDENCE applies when data is limited or the information is still emerging.